A newly promoted team lead at a logistics software company wants to read a first-hand account from someone who manages an AI product and also uses that product in her own daily work. One such account is "Product development in the agentic era," an article on claude.com written by Jess Yan, the product manager for Claude Managed Agents. In it she describes how she uses Managed Agents to unblock herself and free up time to hone her craft as a product manager. The article covers how she prototypes against API specs with Claude Code, how she divides her work across Claude's products, and three example agents she built: adoption analytics, developer sentiment monitoring and demo building. It also offers patterns readers can borrow for their own workflows.